A biotech analyst has watched a trial forecast's simulation pass review. She now needs a description that a reader of the final report can follow, with the equations and evidence laid out, and she wonders who writes it.

In the Clinical Trial Forecast skill, in the anthropics/life-sciences GitHub repository, that job belongs to the prompt `clinical-trial-forecast/prompts/sim_finalize.md`. It casts Claude as a quantitative scientist working on a Monte Carlo simulation that has already been accepted. Claude is asked to produce the publication-grade description that the report will present. That description has four parts: every stage of the architecture with its mathematics, every parameter with its evidence anchor, the standard forecast figures, and the summary statistics. The prompt models these deliverables on a professional trial-forecast report, with figure titles that state the takeaway.